**Decision guide: does Glean Dev Docs fit the question?**

A developer browsing the Claude marketplace can judge the Glean Dev Docs plugin with four checks.

1. **Is the work about building with Glean?** The plugin's listing gives "building with Glean" as the purpose of the documentation it covers, so a project that builds with Glean matches it.

2. **Is the need to look something up?** Glean Dev Docs is described as a search plugin. It searches developer documentation, which suits a person who wants to find what the documentation says on a topic.

3. **Does the topic fall in a named area?** The listing names integration guides, MCP (Model Context Protocol, which connects AI applications to tools and data), SDKs (software development kits) and APIs (application programming interfaces). A question about a Glean SDK falls inside that scope, as does one about a Glean API or about MCP.

4. **Would the answer be in public documentation?** The stated scope is "the public Glean developer documentation," so the plugin fits questions that those public pages address.

For someone who also weighs verification status when choosing plugins, Glean Dev Docs carries the "Anthropic verified" label in the Claude marketplace.